Priya maintains a monorepo with a dozen nested `CLAUDE.md` files. She wants a record of which ones Claude Code actually pulls in, and she also hopes a script could stop one outdated file from loading.

The `InstructionsLoaded` hook covers the first goal only. A hook is a handler, such as a shell command, that Claude Code runs automatically at a point in its lifecycle. This event fires when a `CLAUDE.md` or `.claude/rules/*.md` file is loaded into context, and its input includes `file_path` and `load_reason`, which her script can write to a log.

It cannot stop the outdated file. `InstructionsLoaded` hooks have no decision control, so they can neither block nor modify instruction loading. Any JSON output fields they return, such as `systemMessage` and `continue`, are discarded by Claude Code. The event is meant for audit logging, compliance tracking, or observability.